At a hotel chain, a Java booking assistant lets Claude check room availability through an older reservations system that sometimes throws exceptions. The developer wrapped the whole conversation loop in a try/catch to rewrite those failures, but the catch never fires.

The reason lies in the tool runner of the Claude API's Java SDK, the beta helper that executes tools when Claude calls them. It catches any exception thrown from a tool's function and automatically turns it into a tool result with `is_error: true`, the flag that tells Claude the call failed. Intercepting tool errors before they are sent to Claude is not currently supported in Java.

To control what Claude reads, move the try/catch inside the tool's function and return your own content, such as "Availability lookup failed for that date." Log the exception there too, since the Java SDK does not log a failed tool.